**Q: I have three old exams from my professor. Is there anything in Anthropic's claude-for-legal repo that can go through them and tell me where to focus?**

Yes. The law-student plugin in Anthropic's claude-for-legal GitHub repository has a skill called exam-forecast, invoked as `/law-student:exam-forecast`. You give it a class name and either share the past exams or provide paths to them. It analyzes exams from the same professor to surface patterns: subject weighting, recurring issue-spot traps, favored types of hypo (hypothetical fact pattern), and the mix of policy versus doctrine. From those patterns it forecasts the likely emphases for your upcoming exam. The skill frames that output as a weighting heuristic for review time, not a prediction.